**Current, stored, and former names in Claude Tag Bundles**

Three names can refer to one repository in the Claude Tag API (beta, header `experimental-claude-tag-2026-10-21`, Claude Enterprise organizations only).

The *current name* is what GitHub has right now. Get Bundle Repositories always reports it, so renaming a repository or a GitHub organization alters the entries that a read returns.

The *stored name* is what the Bundle recorded when the list holding the repository last changed. It influences when a former name is accepted. It isn't refreshed by a request that changes nothing, nor by a removal-only request when the organization stores data outside the US or uses, might use, or couldn't be checked for a customer-managed encryption key (CMEK).

A *former name* typically lingers in a client's saved list, and Update Bundle Repositories refuses it:

| Change on GitHub | Response |
| --- | --- |
| Repository renamed | `400` with `repository_renamed` |
| Repository transferred to another connected GitHub organization | Can be the same error |
| GitHub organization renamed, former `owner/*` sent | `repository_not_available` |

A `repository_renamed` error pairs every former name with its current one in `error.details.current_names`. Substitute those names and resend.

Refusal has exceptions once something else takes the name, and acceptance can then grant a different repository. Consider a Bundle holding `acme/api` after that repository becomes `acme/api-v1` and a newcomer claims `acme/api`. A write access list of `["acme/api"]` still draws `repository_renamed`, and `["acme/api-v1"]` is a no-op. Listing both names grants both repositories. Granting the newcomer alone takes two requests, in this order:

```json
{ "repositories": ["acme/api", "acme/api-v1"] }
```

```json
{ "repositories": ["acme/api"] }
```